**Q: I've used Notion's API for a while, and I want to confirm something: when a data source's parent shows `database_id`, that's the database containing it?**

Yes. The Notion API reference in the notion-api skill of Anthropic's claude-tag-plugins repository describes this shape as a data source's parent, pointing to the container database:

```json
{"type": "database_id", "database_id": "..."}
```

The database is the container, while each data source inside it owns a schema and rows. `GET /data_sources/{id}` returns a `parent` that is the database. When you add another data source to an existing database with `POST /data_sources`, the body is `{parent:{database_id}, title?, properties}`. Rows use a different parent type, `data_source_id`.